AWS credentials could be supplied in two main ways for Claude integrations that authenticate with them, according to guidance from July 2024. The first way is to provide the credentials directly: an access key, a secret key and, optionally, a session token. The second is to rely on the default AWS credential providers, which cover the `~/.aws/credentials` file and environment variables.